**Bill and link to organizations** is an option under **What the app can do** in the Claude Console's form for creating an OAuth app. For Linked billing (beta) it must be selected, because it grants the `billing:attribution` scope, which lets the app bill customers. The same creation flow has a checkbox where the creator accepts the Linked Billing Beta Terms on behalf of their organization.